`inputRequests` in a `tasks/get` response is effectively a point-in-time snapshot of all outstanding server-to-client requests for a task, according to SEP-2663, the Model Context Protocol (MCP) Tasks Extension proposal (created 2026-04-27, Final; the current specification is authoritative). A request stays in the snapshot while it is outstanding, so a client that polls again before the user has answered receives the same entry again. For UX purposes, clients are advised to deduplicate entries that share a key, such as the `"name"` elicitation in the proposal's example.